On the train home, a developer taps through every menu of the Claude app on his Android phone. He is building a plant-care reminder service on the Claude API, he bought Claude Ultra inside Claude for Android two months ago, and he is starting to think that in-app purchases were left out of the monthly API credits.

They were not left out. An eligible plan (Max, Ultra, or Team) qualifies when it was purchased through Claude for Android or Claude for iOS. The claim itself happens elsewhere: on claude.ai, in a web browser.

He opens claude.ai in a browser and, as an Ultra subscriber, goes to **Settings > Billing**. In the **API credits** section he selects the Claude Console organization where the plant-care service runs. Ultra's monthly credit of $200 USD then goes to that organization.